**Worked example: a browser task in a Claude Code cloud session with no repository**

Priya wants to try a browser-automation script that belongs to none of her projects. Three changes in Claude Code 2.1.318 (November 4, 2026) affect how her cloud session goes.

First, she starts the session. The release added a No repository option, which lets a cloud session start without picking a repository. The option was added for Anthropic-hosted environments, and Priya's environment is one, so she selects it.

Next, her script needs a browser, and it does not use Playwright. The release added the usual Chrome names to cloud sessions so that tools other than Playwright can find the built-in Chromium. Her tool can locate it through `google-chrome` or through `CHROME_PATH`. She prints the variable to check it:

```bash
echo "$CHROME_PATH"
```

Finally, she notices that one connector is blocked. Her team has a URL entry in `deniedMcpServers`, the list of MCP servers to block. Version 2.1.318 widened what such an entry covers. It began blocking Anthropic-provided servers whose upstream URL matches the entry. It also began blocking connectors in cloud sessions and on self-hosted runners, where the session is given the connector's own URL. Priya's session was given that URL, so the entry applied.

Her teammate asks whether a URL entry blocks a connector everywhere. It does not. Outside the case where the session is given the connector's own URL, the connector has to be denied by name.